**OpenTelemetry headers stay fixed during a remote session**

Helper-generated export headers in a Claude Desktop SSH remote session are obtained once, at session start, and remain in use until that session ends. They also come from the device side of the connection, even though Claude Code itself is executing on the SSH host. The setting behind this behavior is `otlpHeadersHelper`, which is run on the device rather than on the host.